The chief operating officer of a logistics firm has AI handling a few isolated tasks and asks whether peers already chain several stages of work together. Anthropic's The 2026 State of AI Agents Report has a benchmark. In the survey Anthropic conducted with Material in late 2025, covering over 500 technical leaders in the United States, 57% of organizations deployed AI agents for multi-stage workflows. Agents here means systems that reason through problems, make decisions and act autonomously. That majority included 16% that had progressed to cross-functional processes spanning multiple teams. The 16% is counted within the 57%, so the two numbers should not be added together. When she briefs her team, the accurate summary is that more than half ran multi-stage workflows and a smaller group had extended them across teams.